**Could my unattended rounds pass `--approve-harness` automatically so they stop halting?**

*The analyzer subagent proposed an edit that touched a harness file, and the next run refused to go.*

No. `--approve-harness` must never be passed from an unattended round, because it is the user's to run. The halt you saw is the eval scaffold's harness-integrity gate working as designed in `/claude-api hillclimb`. The gate compares a hash of the runner, its lockfile and the files listed in `_state.json.harness_paths` with the last approved hash. A round that edits a listed harness file, whether by accident or through an analyzer proposal, stops the next run until you have seen the diff and said OK. Read the diff, then approve it yourself if it is acceptable.